**Repeated login prompts or login failures in Claude Code**

When Claude Code keeps asking for authentication or fails to log in, the first remedy is to force a clean logout and login across two terminal sessions:

```bash
claude /logout
# Close terminal
# Open new terminal
claude
```

Only if the trouble continues does the second remedy apply: removing the stored auth data with `rm -rf ~/.config/claude-code/auth.json` and then running `claude` once more. Both remedies are set out under Authentication Issues in the troubleshooting guide of Anthropic's `claude-code-monitoring-guide` repository.